The hook-development skill in plugin-dev, Anthropic's toolkit for developing Claude Code plugins, covers nine hook events, which the plugin's README lists under "All hook events". They are PreToolUse, PostToolUse, Stop, SubagentStop, SessionStart, SessionEnd, UserPromptSubmit, PreCompact and Notification. The skill is intended for event-driven automation, validating operations and enforcing policies in a plugin.